Tenants report leaks through a building-maintenance app that renews their Claude logins in the background. Its failure handler is a stub reading "TODO: which errors matter?"

In signing in with Claude (beta, so details can change), a refresh is a token request with `grant_type` set to `refresh_token`. Three errors need three responses:

```python
REFRESH_FIXES = {
    "invalid_scope": "omit scope or send only approved scopes",
    "invalid_grant": "sign the person in again",
    "invalid_client": "check client assertion and Offline access",
}
```

`invalid_scope` means that the refresh asked for a scope the tenant didn't approve. `invalid_grant` means that the refresh token has expired or is no longer valid. `invalid_client` points at the app: either the client assertion failed, or **Offline access** is off on the app's **Permissions** tab. If it's off, turn it back on, and refresh tokens that were still valid work again.